**Finding the session, transcript and directory inside any hook (Python Agent SDK)**

A hook callback in the Python Agent SDK can learn which session it belongs to, where that session's transcript file is, and which directory is current, whichever event fired it. The keys are `session_id`, `transcript_path` and `cwd`, and each holds a `str`. They are always there because they come from `BaseHookInput`, the `TypedDict` whose fields every hook input type in `claude-agent-sdk` shares.

```python
def describe(hook_input):
    print(hook_input["session_id"])
    print(hook_input["transcript_path"])
    print(hook_input["cwd"])
```